A QA tester lets Claude work through a desktop app in the background during a Code session in Claude Desktop. When a colleague asks to see her screen, she wants the activity in her apps to end at once. Her habit has been to quit Claude Desktop entirely.

The Stop control handles this. In Claude Desktop v19.9903.1 (2026-12-10), Stop in Code sessions was changed so that it also ended background agents' use of the person's apps. The same release added a Stop button that shows while background agents are using those apps.

On that version, the tester presses Stop in the Code session, or the Stop button that appears while background agents use her apps. Their use of her apps then ends, and she doesn't need to quit the application.